**The traceability file in MCP conformance testing**

SEP-2484 is a Process proposal for the Model Context Protocol (MCP), created 2026-03-27 and now in Final status. It is kept as a historical record of the accepted design, so later protocol changes are found in the current specification. The proposal requires a Standards Track SEP that changes observable protocol behavior to have a conformance scenario before it can move from `Accepted` to `Final`, and a traceability file accompanies that scenario.

The traceability file is YAML, is named `sep-NNNN.yaml`, and lives in the MCP conformance repository. For each normative requirement in the SEP's Specification section, it either names the check that exercises the requirement or records why the requirement is excluded. It has three top-level keys: `sep` holds the SEP number, `spec_url` points to the specification, and `requirements` lists the rows.

```yaml
sep: 1234
spec_url: https://modelcontextprotocol.io/specification/draft/section#anchor
requirements:
  - check: sep-1234-foo-present
    text: "MUST include `foo` in the response"
  - check: sep-1234-qux-present
    text: "SHOULD include `qux` when available"
  - text: "MUST be rendered in a monospace font"
    excluded: "Client rendering; not observable at the protocol level"
```

A tested row pairs `check` with `text`. An untested row pairs `text` with an `excluded` reason and can also carry an `issue` link.

The file is complete when every MUST, MUST NOT, SHOULD and SHOULD NOT has a row, along with the RFC 2119 equivalents SHALL, REQUIRED and RECOMMENDED. A MAY statement needs no row. In the example, a miss on `sep-1234-qux-present` is reported as a warning rather than a failure, because it tests a SHOULD-level requirement.

Because the mapping is structured data, tooling can link a failing check back to its specification section, and the conformance CLI can report coverage for each SEP.